A legislature passes a new insurance rule, and a product manager at a carrier has to tell her board how long it will take to build it into their systems. The historical answer is long: across the insurance industry, embedding a new regulatory rule has taken 12 to 18 months, according to Anthropic's customer story about DXC Technology. DXC, whose platforms run billions of policies, reports a much shorter timeline with Claude. In DXC's use, Claude ingests complex legislation in seconds to minutes. DXC executive Bill Pieroni summed up the change: "stuff that took months now is days." The two timings describe different steps. Seconds to minutes is how long Claude takes to ingest the legislation, while days is how long DXC now takes to embed the new rule.